**How to Join a Zoom Meeting Without Logging In (Windows Meeting SDK)**

These steps follow the example in the Zoom plugin for Claude (anthropics/knowledge-work-plugins) and assume the app has already authenticated with its JWT.

1. **Create the meeting service.** Include `meeting_service_interface.h`, which declares `IMeetingService`, and call `CreateMeetingService(&g_meetingService)`. Stop if the result is not `SDKERR_SUCCESS` or the pointer is null.
2. **Register a listener.** Pass an `IMeetingServiceEvent` implementation to `SetEvent`. The SDK reports meeting status through it.
3. **Fill in a `JoinParam`.** Set `userType` to `SDK_UT_WITHOUT_LOGIN`, then populate the `JoinParam4WithoutLogin` struct found at `joinParam.param.withoutloginuserJoin` with `meetingNumber`, `userName` and `psw`, the passcode. The example turns video off and leaves audio on, because a bot typically joins without video but needs to hear.
4. **Call `Join(joinParam)`** and compare its result with `SDKERR_SUCCESS`.

```cpp
SDKError err = CreateMeetingService(&g_meetingService);
if (err != SDKERR_SUCCESS || !g_meetingService) {
    return false;
}

g_meetingService->SetEvent(new MyMeetingListener());

JoinParam joinParam;
joinParam.userType = SDK_UT_WITHOUT_LOGIN;

JoinParam4WithoutLogin& param = joinParam.param.withoutloginuserJoin;
param.meetingNumber = meetingNumber;
param.userName = userName;
param.psw = passcode;
param.isVideoOff = true;
param.isAudioOff = false;

err = g_meetingService->Join(joinParam);
if (err != SDKERR_SUCCESS) {
    return false;
}
```

Here `MyMeetingListener` is the app's own class derived from `IMeetingServiceEvent`. A success code from `Join()` does not place the app in the meeting. The app keeps waiting until `onMeetingStatusChanged(MeetingStatus status, int iResult)` delivers `MEETING_STATUS_INMEETING`.